"This session restarted after its next /loop wakeup was due" is a Claude Code notice about a self-paced `/loop` in a background session. The session's process ended while the loop awaited its next wakeup, and that wakeup came due before the next process started. The loop has stopped, and the missed wakeup won't fire late. Reply with something like `keep the loop running` so Claude can schedule another; otherwise do nothing. Before v2.1.295, no notice appeared.

```text
This session restarted 12m after its next /loop wakeup was due, so that wakeup will not fire. The loop stays stopped until Claude schedules it again: reply to continue it.
```